An elevator maintenance firm's field app has just uploaded a service bulletin PDF and received a JSON response. The developer sees `id`, `filename` and several other fields, and needs to know which one lets Claude read the bulletin.

The `id` in a Claude Files API upload response is the value to pass as `file_id` in a Messages request. In the Python SDK, one user message carries the instruction in a `text` block, followed by a `document` block that points to the file:

```python
file_id = uploaded.id

response = client.messages.create(
    model="claude-opus-5-6",
    max_tokens=1024,
    messages=[
        {
            "role": "user",
            "content": [
                {"type": "text", "text": "Please summarize this document for me."},
                {
                    "type": "document",
                    "source": {"type": "file", "file_id": file_id},
                },
            ],
        }
    ],
)
print(response)
```

Here `uploaded` is the result of `client.files.upload`. Later requests in the same workspace can reuse the ID without re-uploading, on any model that supports the file type.